**When is dropping the credit token the right recovery?**

*I'm writing a switch statement over Claude fallback credit errors and want a "resend without token" case.*

These three 400 `invalid_request_error` messages from the fallback credit beta (`fallback-credit-2026-07-01`) fit that case:

```text
fallback_credit_token: has already been redeemed; retry without it
fallback_credit_token: cannot be redeemed from a sandbox with restricted network access; retry without it
fallback_credit_token: invalid or malformed
```

The first means that a token from a message thread was used already. The second means that code in a sandbox with limited networking sent the retry. The third has an alternative: the token was changed or cut off, so sending it exactly as the refusal delivered it also fixes the error. An expired token (`has expired; retry without it`) belongs in the same case.